`seps/README.md` and `docs/community/sep-guidelines.mdx` are the two files that describe the Model Context Protocol (MCP) SEP process under SEP-1850, accepted on 2025-11-28. `docs/community/sep-guidelines.mdx` serves as the contributor-facing instructions. `seps/README.md` is the concise reference for formatting, naming, sponsor responsibilities and acceptance criteria. SEP-1850 requires both documents to reflect the pull request-based workflow for MCP proposals and to be kept in sync.